Tomás built a multi-stage deployment plugin that records its progress in a file, and now he wants a "carry on" command that works out the next step without him typing the stage name.

The command-development skill in Anthropic's plugin-dev plugin (claude-plugins-official repository) shows how in its advanced-workflows reference. The Claude Code slash command declares the Read and Write tools and pulls the state file in through a file reference, the `@` syntax followed by a path:

```markdown
---
description: Continue deployment workflow
allowed-tools: Read, Write
---

Current stage: @.claude/plugin-name-workflow.local.md

[Parse YAML frontmatter to determine next step]

Next action based on state: [determined action]
```

The state file starts with YAML frontmatter holding fields such as `stage`, `tests_passed` and `build_complete`. The command parses that frontmatter and chooses the next action from it, so the saved state, and not Tomás's memory, decides what happens next.